**Rollout of the Claude Enterprise Analytics API session counting change**

The session counting change announced on November 20, 2026 for the Claude Enterprise Analytics API redefines when a chat in Chat and Cowork unified counts as a session. It reaches chats gradually, and existing chats can change later than new ones. A chat follows the previous rule, based on moving into a Cowork cloud session (a sandbox where Claude runs code), until the change reaches it. Activity from before that point is not recounted, and the API does not show which rule a chat follows.